**`ZoomVideoSDKRawDataMemoryMode`**

`ZoomVideoSDKRawDataMemoryMode` is the enum in the Zoom Video SDK for Linux that names the memory mode for raw data. It has two values: `ZoomVideoSDKRawDataMemoryModeStack` for stack mode and `ZoomVideoSDKRawDataMemoryModeHeap` for heap mode. The Linux API reference in the Zoom plugin of Anthropic's knowledge-work-plugins repository declares the stack value first and the heap value second.

```cpp
enum ZoomVideoSDKRawDataMemoryMode {
    ZoomVideoSDKRawDataMemoryModeStack,
    ZoomVideoSDKRawDataMemoryModeHeap
};
```